A Windows message loop is required for callbacks from the Zoom Meeting SDK for Windows to fire, warns the Zoom plugin's Windows Meeting SDK skill in Anthropic's knowledge-work-plugins repository. The warning covers the authentication callback that follows `SDKAuth`. The skill's example repeats until `done` is set, drains pending messages on each pass, and then sleeps for 100 milliseconds:

```cpp
while (!done) {
    MSG msg;
    while (PeekMessage(&msg, NULL, 0, 0, PM_REMOVE)) {
        TranslateMessage(&msg);
        DispatchMessage(&msg);
    }
    std::this_thread::sleep_for(std::chrono::milliseconds(100));
}
```